Users log in to Claude and grant their approval on Claude's side, not inside the developer's product. The product's back end gets them there by answering the button click with an HTTP 302. In the Sign in with Claude beta of Claude Platform, this redirect is the first step of the flow, and its target is the authorization endpoint at `https://auth.claude.com/oauth/authorize`.